A workflow, which is a series of calls to Claude through predetermined steps, is the better choice over an agent in two situations when building with the Claude API. The first is when you can picture the exact flow or steps that Claude should go through to solve the problem. The second is when your app's user experience (UX) constrains users to a set of tasks.